**Once I have a service in the Zoom Contact Center Android SDK, the lifecycle calls are init, login, logoff and fetchUI. Did I get that right?**

You did, going by the Android reference map in the Zoom plugin, a Claude plugin kept under `partner-built` in the GitHub repository anthropics/knowledge-work-plugins. The map, which indexes the SDK's types and methods, gives four service lifecycle methods:

```
init(item)
login()
logoff()
fetchUI()
```

Only `init(item)` is shown with an argument; the other three have empty parentheses. The counterpart to `login()` is spelled `logoff()`. The service-level `init(item)` is listed apart from `ZoomCCInterface.init(...)`, which the map places under SDK initialization and context.